**Q: Project threads won't run on my own machine. What setting am I missing?**

Check Remote Control first. In the new version of Claude projects (public beta on Team and Enterprise plans), Claude starts a thread for each piece of your work, and a thread can run on a user's own computer only when Remote Control is on for the organization. You'll find it under Organization settings > Claude Code. Both Team and Enterprise plans have Remote Control off by default, so unless it has been switched on there, threads can't run on your computer even when Projects itself is enabled.